Standing instructions for a Claude API request, such as "You are a helpful coding assistant.", can be written in TypeScript in two forms. A string suits the simple case, while an array of text blocks lets a block carry `cache_control` for prompt caching. Either form goes in the same top-level field of `client.messages.create`, named `system`.

```typescript
// STABLE_SYSTEM is a string holding the system prompt
const response = await client.messages.create({
  model: "claude-opus-5-6",
  max_tokens: 16000,
  system: [
    { type: "text", text: STABLE_SYSTEM, cache_control: { type: "ephemeral" } },
  ],
  messages: [{ role: "user", content: "How do I read a JSON file?" }],
});
```